# Worked example: moving a chat app from Claude Haiku 4.5 to Claude Sonnet 4.6

A multi-turn chat application uses the Anthropic Python SDK and the Claude Messages API. It runs on Claude Haiku 4.5 with extended thinking, the budget-based mode, because that model has no other thinking mode. The team now wants Claude Sonnet 4.6, which has adaptive thinking, a mode whose depth comes from an effort level.

Claude Sonnet 4.6 would still accept `{"type": "enabled", "budget_tokens": 10000}`, but extended thinking is deprecated there. The team changes the model and the thinking settings together, removing the budget and adding `output_config`:

```python
client = anthropic.Anthropic()
prompt = "A $120 jacket is 25% off, and I have a $15 coupon. Which comes first?"

response = client.messages.create(
    model="claude-sonnet-4-6",
    max_tokens=16000,
    thinking={"type": "adaptive"},
    output_config={"effort": "high"},
    messages=[{"role": "user", "content": prompt}],
)

for block in response.content:
    if block.type == "text":
        print(block.text)
```

Changing models also changes a default that affects conversations with history. On Claude Haiku 4.5, thinking blocks from earlier turns were stripped. Claude Sonnet 4.6, like other Claude 4.6 and later models, keeps them in the context, and they are billed as input.

Before sending production traffic to the new configuration, the team replays a sample of real requests. It compares the quality of the answers, the latency, and the `usage.output_tokens_details.thinking_tokens` count against what the old setup produced.

One more default would matter in a later upgrade. If the app shows thinking text and moves on to a Claude 4.7 or later model, it needs `display` set to `"summarized"`, because those models otherwise return empty thinking text.